The `admin` profile created by the login below gives an organization admin a terminal credential for the Claude API with the `org:admin` scope. It becomes the active profile, so the Anthropic Terraform provider can create a pipeline's service account, federation issuer, and federation rule in a single apply run at the terminal. It stays active until you switch back to `default`.

```bash
ant auth login --profile admin --scope org:admin
terraform apply
ant profile activate default
```